**Set Spend Limit for Claude Enterprise organizations**

For a Claude Enterprise organization, the Claude API's beta Set Spend Limit method (`POST /v1/organizations/spend_limits`) sets `user` limits only, each capping the metered spend of a single member. The organization's broader defaults are handled elsewhere: seat-tier, group, and organization-level default spend limits are configured in claude.ai. Sending an `organization` or `workspace` scope from a Claude Enterprise organization returns HTTP 400.